Span volume at an online retailer's collector jumped one afternoon, and the data came from a load-testing workspace that had been silent for months. Daniel, who pays for the collector's storage, wants to find the change behind it.

He can look in the Compliance API feed, `GET /v1/compliance/activities`, for `platform_telemetry_destination_workspace_removed` activities. Each one records a workspace being taken off the workspace list of a telemetry destination, an endpoint registered to receive telemetry. Two causes produce it: someone changed the list, or the destination itself was deleted.

The list type decides the outcome. On an "include" list, removal means the destination stops receiving that workspace's spans. On an "exclude" list, removal means the destination receives them again, unless the destination was deleted. A removal from an "exclude" list would match Daniel's spike, and the activity's `actor` shows who made it.